**Comparing the Six Cost Basis Strategies in TRES Finance**

A cost basis strategy, also called a costing method, determines how acquired lots of an asset are treated when the asset is disposed of. TRES Finance offers six of them. The tres-cost-basis skill, part of the TRES Finance plugin for Claude Code, describes them as follows.

| Strategy | How lots are treated | Note from the skill |
|---|---|---|
| `FIFO` | Earliest acquired lots are disposed of first | First-in, first-out; called the most common method |
| `LIFO` | Most recently acquired lots are disposed of first | Last-in, first-out |
| `AVG` | Weighted average cost across all lots | |
| `MAX_GAINS` | Lowest-cost lots are disposed of first | Maximizes realized gains |
| `MAX_LOSSES` | Highest-cost lots are disposed of first | Maximizes realized losses; useful for tax-loss harvesting |
| `FIFO_IMPAIRMENT` | FIFO with impairment accounting support | For organizations using impairment write-downs |

FIFO and LIFO order lots by acquisition time and start from opposite ends. MAX_GAINS and MAX_LOSSES order them by cost, again from opposite ends. AVG works from one weighted average over all the lots. FIFO_IMPAIRMENT keeps the FIFO order and adds impairment accounting.

An organization has to have a strategy defined before TRES Finance can run any cost basis calculation. The skill handles this as a prerequisite gate, which runs automatically when a user wants to calculate cost basis or first asks for help with it. The gate exists so that a calculation never runs without an explicit strategy choice.